# What an automatic raise reverts to in `anthropic_beta_spend_limit`

The Anthropic Terraform provider, which is public beta software, models a spend limit as the `anthropic_beta_spend_limit` resource: a cap on metered spend for one scope and period. A Claude Enterprise member's per-user limit, and no other kind, can carry an automatic raise. The raise is set when the member's spend-limit increase request is approved automatically, and the read-only `auto_raise` attribute describes it. That attribute is `null` when the limit has no raise.

A raise is temporary. Anthropic reverts the limit some time after `auto_raise.expires_at`, and the nested attribute `auto_raise.reverts_to` says what that revert will do. There are two possible outcomes, each represented by a read-only nested variant:

- `amount` means the revert restores the member's earlier per-user amount.
- `inherited` means the revert removes this limit, so that an inherited one applies again.

The two variants differ in what they hold. Inside `auto_raise.reverts_to.amount` is one read-only String attribute, itself named `amount`, so its full path is `auto_raise.reverts_to.amount.amount`. Its value is the per-user limit that the member had before the raise. It is written as a non-negative integer decimal string in the minor unit of the limit's `currency`, the read-only ISO 4217 code of the organization's billing currency. For USD the minor unit is cents, and "50000" is $500.00.

The nested schema for `auto_raise.reverts_to.inherited` lists no attributes of its own. It carries no figure comparable to the earlier per-user amount that the `amount` variant reports.